**What do I end up with if I'm on QuickBooks Payroll, or have no payroll software hooked up at all?**

In both cases the plan-payroll skill from Anthropic's Small Business plugin ends with a validated run sheet that you key in yourself. For QuickBooks Payroll, that's because the connector offers reads but no write for staging a run; the skill calls this what the connector holds today, not a lesser path. With neither Gusto nor QuickBooks Payroll, the run sheet for manual entry is treated as a complete outcome, not a degraded one. The same applies when Gusto reports blockers, and then the run sheet inherits the blocker list from the payroll-prep skill.